Marcus leads a support engineering group that has written several skills of its own. For a quarterly cleanup he wants a list of only those, without the ones Anthropic created mixed in.

The optional `source` argument of the `anthropic_beta_skills` data source does this filtering. The data source belongs to the Anthropic Terraform provider (`anthropics/anthropic`), which is public beta software. When `source` is provided, only skills from the specified source are returned. The value `"custom"` returns only user-created skills, and `"anthropic"` returns only Anthropic-created skills.

```hcl
data "anthropic_beta_skills" "ours" {
  source = "custom"
}

data "anthropic_beta_skills" "from_anthropic" {
  source = "anthropic"
}
```

Marcus needs the first block, and he reads the result from `data.anthropic_beta_skills.ours.items`. The second block gives him the Anthropic-created skills if he later wants to compare the two lists.